`traces.content_mode` is a string setting of `anthropic_telemetry_destination` in the Anthropic Terraform provider, and it controls what the spans exported to an OpenTelemetry destination contain. The available values are "metadata_only" and "content". It defaults to `metadata_only` on create, and on update `null` sets `metadata_only`. Choosing `content` adds model prompts, responses, and tool inputs and outputs to the spans.

```terraform
traces = { content_mode = "content" }
```